The Wealth.com plugin for Claude, according to its Claude marketplace listing, lets a financial advisor look up any client in their book, meaning the set of clients the advisor serves. The advisor can then pull a complete picture of that client's estate in seconds. The listing says this requires no switching of tabs and no digging through PDFs.